.NET 8/10, Java, EC2, and Aurora are the destinations of four platform migrations that one Claude marketplace plugin handles. Their starting points, in the same order, are .NET Framework, mainframe COBOL, VMware virtual machines, and SQL Server. All four paths belong to AWS Transform, a plugin for migrating and modernizing codebases to AWS.